# Staging Social Posts Without a Scheduler: The CSV Path in social-content-engine

The social-content-engine skill belongs to Anthropic's small-business plugin, published in the knowledge-work-plugins repository. Its worked example follows Okonkwo Mechanical, a made-up HVAC company owned by Ray Okonkwo, through a July content calendar for Facebook, Instagram and one email. Staging is the step where finished posts are prepared for scheduling.

Ray's HubSpot account is on the Starter plan, which has no social scheduling. The skill therefore takes what it calls the CSV path: it produces a file holding the same dates, captions and images, and Ray imports that file into Buffer or Later himself. The handover message in the example reads:

```
Your HubSpot plan doesn't include social scheduling, so here's a CSV you can
import into Buffer or Later — same dates, captions, and images:

  content-calendar-july.csv

Two things to know before you import:
  - The Jul 8 Facebook row reuses the Instagram image, cropped to 1200×630
  - Nothing publishes until you import it and hit schedule

The email for Jul 11 is above. Paste it into your email tool when you're
ready — I haven't queued it anywhere.
```

Two notes come with the file. One flags the row that borrows another channel's picture in a different crop, here the Jul 8 Facebook post built from the Instagram image at 1200×630. The other makes clear that the CSV publishes nothing on its own, since Ray must both import it and hit schedule.

The Jul 11 email about service-plan renewals is handled separately. It is text only, and Claude says outright that it has not been queued anywhere. Ray pastes it into his own email tool whenever he is ready.